**Who leads the MCP finance group?**

Bloomberg and Saxo Bank are the organizations of the two people leading one Model Context Protocol (MCP) community group in its initial term. From Saxo Bank comes Peder Holdgaard Pedersen (@PederHP on GitHub), and from Bloomberg comes Sambhav Kothari (@sambhav on GitHub). Each serves as a Facilitator of the MCP Financial Services Interest Group, also called FSIG.